Returning a Claude Enterprise member to whatever default spend limit they inherit from their seat tier, group, or organization means removing their individual override. The Spend Limits API (Claude Enterprise organizations only) does this with `DELETE /v1/organizations/spend_limits/{spend_limit_id}`, called with an Enterprise Admin API key that has `write:spend_limits`. The endpoint will not delete a seat-tier, group, or organization-level row. Python code passes the override's ID to the beta `delete` method:

```python
client = anthropic.Anthropic()

removed = client.beta.organization.spend_limits.delete("spl_01RsTuVwXyZaBcDeFgHiJk")
print(removed.id)
```